Method, path, headers and body make up the wire request, and they are what a test should assert on when the code under test shapes a request. Such tests go through the public API with HTTP mocked, and each behavior change needs one that fails beforehand and passes afterward. Because generated API-method tests do nothing more than check shapes against the mock server, hand-written code has its behavior tested in a hand-written file. These requirements are set by `CLAUDE.md` in the anthropic-sdk-typescript repository.